**Claude Enterprise user-management endpoints exit beta**

The user-management endpoints of the Admin API, which serve Claude Enterprise (claude.ai) organizations, came out of beta on August 19, 2026. They covered members, invites, groups, and custom roles. Group and custom-role requests no longer required this header, and requests that still sent it were accepted unchanged:

```
anthropic-beta: ce-user-management-2026-07-13
```